**Troubleshooting: reading the test call before you stop an MCP tunnel install**

*Context.* Before you stop a departing install of a Claude Enterprise MCP tunnel, you prove that a remaining install can serve requests. The only reason to skip this check is that calls already fail on every install.

*Producing a log line.* An organization member finds the connector in their claude.ai connector settings, clicks **Connect** to sign in, and asks Claude to use one of the connector's tools. Read the `mcp-proxy` log within 2 minutes of that call, using the remaining install's cluster context, name and directory.

On Helm:

```bash
kubectl -n mcp-tunnel logs -l app.kubernetes.io/component=gateway \
  -c mcp-proxy --prefix --tail=-1 --since=2m | grep "request completed"
```

On Docker Compose:

```bash
docker compose logs --since 2m mcp-proxy | grep "request completed"
```

Pick the line whose `request_host` is the connector's hostname. Its `status` field is your MCP server's response.

**The status is `200` or `202` at the time of the request.** The tunnel works through this install, and you can go on to stop the departing one.

**The status is `401` from before sign-in.** That is normal. Look for the line from the tool call itself.

**There is no line, or a different status.** Find where the request failed. Keep in mind that any connected tunnel client can receive a request, so repeat the test until the remaining install logs `200` or `202`.

**The install isn't called `mcp-tunnel`.** Substitute its install name for `mcp-tunnel` in the commands. For Docker Compose, check that you are in that install's deployment directory. Argo CD and `kubectl apply` deployments use the Helm command.